**Q: Our image registry went down and no new self-hosted Claude Managed Agents sandboxes would start on Kubernetes, even though the nodes had the image already. Can that be changed?**

Yes. What you saw is the default: sandbox pods can't start while the registry is unavailable. To use the images that are already on the nodes, set `image.pullPolicy` to `IfNotPresent` in `cma-values.yaml`, the values file for the `cma-sandboxes` Helm chart:

```yaml
image:
  registry: us-docker.pkg.dev/my-project/cma
  pullPolicy: IfNotPresent
```

The policy comes with one rule: never reuse a tag. If you rebuild an image and push it under a tag that the nodes already hold, they keep running the old image.